A red underline appears beneath `scope_id` in the editor of a developer working on a marathon-training app. He wants to list the weekly running plans an agent saved during one session, and his TypeScript project installed the Anthropic SDK a long while ago.

The installed version is the thing to check. `scope_id` is the `files.list` parameter that restricts Files API results to one Claude Managed Agents (beta) session, and older SDK releases do not type it. The minimums are:

- TypeScript: `@anthropic-ai/sdk` 0.88.0
- Python: `anthropic` 0.92.0

After upgrading, he passes `scope_id: session.id` together with `betas: ["managed-agents-2026-04-01"]`, since `client.beta.files` does not send that header itself. If the upgrade has to wait, a follow-up `user.message` can ask the agent to `read` its files in `/mnt/session/outputs/` and return them, a stopgap that handles text only and costs output tokens.